**Where in our codebase should I go looking when preserved thinking reports `model_binding_mismatch`?**

Search for every place that sets the request's `model` field. Preserved thinking replays Claude's earlier `thinking` blocks, and each block's signature records its producing model. The mismatch means that a model unable to read those blocks received the conversation.

Two kinds of code usually cause it:

- Logic that chooses a model ID per turn, such as sending easy turns to a cheaper model.
- Fallback or router code that moves one conversation to another model, for example when the primary is unavailable.

Serializers, truncation helpers and history stores are the wrong suspects for this signal. The `model` field is not part of the conversation record, so changing it is not an edit.